Around fifty eval cases and five or more trials of each configuration are what the August 2026 Claude Cookbook cost-optimization guide recommends before a production choice, to minimize nondeterministic variance. Its own demonstration was smaller, with ten claims and two trials per row. Holding a 100% pass rate, it achieved a 13x cost reduction from its starting point of unoptimized Opus High. The winning Claude API configuration was Sonnet at medium effort plus an explicit prompt-cache breakpoint on the system block.